`pending` and `active` are two values of `programs.efs.status` on a Claude Platform user profile. `pending` means Anthropic hasn't decided on Enterprise Frontier Safeguards (EFS), so the platform keeps the customer's requests out of the workspace with EFS on and checks later. `active` means approved, and the platform continues once the `storage` and `human_review_exemption` features are `active` too. When `programs.efs` itself is `null` (`None` in Python and Rust, `nil` in Ruby, `Optional.empty()` in Java), the customer has no EFS status.